Five types of document are laid out for technical writing in the Engineering plugin of the anthropics/knowledge-work-plugins repository: README, API documentation, runbook, architecture doc and onboarding guide. A team that needs any one of these, from an endpoint reference to a guide covering environment setup, finds its outline in the plugin's skill called `documentation`.